**A plugin path that stops at a space in a Claude Code hook error**

When a Claude Code plugin hook fails, or blocks a tool call or prompt, and its message shows the plugin's path ending abruptly at a space, the hook's shell-form command has a variable without quotes. Running `claude plugin validate` on the plugin's directory points to the spot through a quoting warning. There are two fixes: write the hook in exec form, or keep the shell form and put double quotes around the variable. The variable in question is `${CLAUDE_PLUGIN_ROOT}`, which becomes `"${CLAUDE_PLUGIN_ROOT}"`.